**Code review: merging a compiled rule into the active ruleset**

The change under review extends a Python moderation service modeled on the Claude Cookbook guide "Content policy enforcement with Claude". `addition` is the output of `compile_single_rule`, which turns one policy sentence into JSON rules.

```python
active["rules"].extend(addition["rules"])
```

**Comment 1: derived fields are dropped.** `addition` has two parts, `rules` and `derived_fields`. A derived field is a value judged by the model, and the compiler may define a new one for a sentence. For the guide's synthetic bonus policy it defined this one (instruction shortened here):

```json
"signup_bonus_over_1000": {
  "type": ["boolean", "null"],
  "judge": "Look at the headline, body copy, and all text in the creative image. ...",
  "source_policy": "custom"
}
```

Rules marked `"uses_llm_fields": true` rely on such definitions, so both dictionaries need merging.

**Comment 2: `active` is mutated and nothing is validated.** Please assemble a separate document, carry over the `uncompilable` list, and run the validator on the result:

```python
active_v2 = {
    "derived_fields": {**active["derived_fields"], **addition["derived_fields"]},
    "rules": active["rules"] + addition["rules"],
    "uncompilable": active.get("uncompilable", []),
}
assert not validate_document(active_v2, schema, context_schema)
```

**Comment 3: show the compiled rules to a reviewer.** Each added rule in the guide carries seven keys. `id` names it, `policy_ref` is `"custom"` for a rule added this way, and `policy_text` holds the wording it enforces. `action` was `"flag"` or `"block"`, and `uses_llm_fields` marks dependence on model judgment. `scope` and `when` hold conditions shaped like `{"field": "state", "op": "eq", "value": "NJ"}`, optionally inside `{"not": ...}`. Printing them in the pull request lets the policy owner compare each rule with the sentence it came from.

Verdict: changes requested.